Scheduling software for dance studios shares a calendar library between two teams. The mobile team limited Claude to reading that library from Slack and told everyone it was now safe from edits. Yet in a joint channel, Claude went on writing to it.

The explanation lies in how Claude Tag Bundles combine. A Bundle grants GitHub access wherever it is attached in Slack. Putting `acme/calendar` in one Bundle's `read_only_repositories` means that this Bundle grants no writes to it. It doesn't override other Bundles: Claude can still write in any channel where another Bundle grants write access.

The developer retrieves the other Bundles attached in that channel and looks in each `repositories` list for `acme/calendar` or an `owner/*` entry covering it, then updates the Bundle that grants the write. These calls use the Claude Tag API, a beta (header `experimental-claude-tag-2026-10-21`) for Claude Enterprise organizations only.